**Am I stuck with /metrics-review as shipped? I thought plugin skills were fixed.**

They aren't fixed. A plugin skill like `/metrics-review`, from the Product Management plugin for Claude Cowork, is a starting point. You can customize it with your own practices and expertise, or save the work you've just done as a skill of your own. After finishing a metrics narrative you're happy with, tell Claude:

```
Make what we've done in this task so far into a skill, or edit the /metrics-review skill with my feedback.
```

This takes a few minutes of conversation, and the skill runs with your standards from then on.